Picture a fintech app mockup that comes back with an off-white page, a Playfair headline, a few italicized accent words and a terracotta accent color. Those traits, together with a background close to `#F4F1EA` and other serif display fonts like Georgia and Fraunces, suit a portfolio, an editorial piece or a hospitality brand. Fintech is among the poor matches, as are healthcare, enterprise apps, dev tools and dashboards. This combination is the consistent house style that Claude Opus 4.8 uses by default for web UIs and for slide decks.